Slides for a coding bootcamp's lesson on the Claude API include a feature table with a HIPAA column. The instructor, who builds the course's sample invoice generator, has reached the row for the reusable instruction packages that the generator loads, and she is unsure whether uploading them and using them need separate entries.

The feature is Agent Skills: modular packages built around a `SKILL.md` file, with optional scripts and templates. Its HIPAA status is Not eligible, and one entry is enough, because the status covers both endpoints involved:

- `/v1/skills`
- `/v1/messages` with `skills`

A Messages API request that lists a Skill in `container.skills` is therefore not HIPAA eligible, just like a call to the Skills endpoint itself. If her table also has a zero data retention column, Agent Skills are Not eligible there too.